Owen is bringing a team of inspectors onto Claude for Government. He owns the newly created organization, and he finds that he cannot give a seat to any of them.

He opens **Settings > Readiness** in the organization admin portal, the page that shows what an organization still needs before its members can use Claude. The check named **Assign a seat tier to the organization** is unfinished. This means that no seat tier is available to the organization at all, and until one is, no member can be given a seat. The gap is at the organization level, which sets it apart from the check **Assign seat tiers to members**, where an individual active member lacks a tier. Either Owen clears it as organization owner, or whoever the step names does, so he reads the step to see whose action is required.